**Q: I've used chat assistants for years, and my main complaint is that they guess when they can't see my material. I gather the "Claude Cowork in an Hour" webinar deals with connecting Claude to my own files and messages. Correct?**

Correct. One of the topics Anthropic lists for "Claude Cowork in an Hour: Where do I start?" is how to give Claude access to your actual work. The examples it names are Drive, email and Slack. The stated purpose matches your complaint: with that access, Claude is "working with real context, not guessing." You don't need to connect anything before watching, since Anthropic says the on-demand session requires no prerequisites and no setup.